An agent loop that resumes paused advisor turns by resending the history can run into 400 errors after a second beta feature is switched on. The advisor tool (beta) on the Claude API lets an executor model get guidance from an advisor model, and its responses sometimes end in `pause_turn`. The feature in question is Resumable Messages. For requests that enable it, the paused response comes with a resumption token that the continuation should use, and enabling the feature on a continuation while omitting the token can be what causes the 400.